**Managed agents**

Managed agents provide a managed environment that runs an agent and its tools. An agent is a build on Claude in which Claude chooses each next step and which tools to use. A developer who has chosen an agent over a single request or a workflow can rely on this environment and doesn't have to build that part themselves.